Mei's team uses Claude through AWS. She copied a colleague's command for removing a storage entry, but it targets `api.anthropic.com` with a bearer key, while her shell holds AWS credentials.

Through Claude Platform on AWS, the beta Delete External Storage call goes to an AWS host, is signed with SigV4 using her AWS credentials, and carries a workspace ID header:

```bash
curl https://aws-external-anthropic.$AWS_REGION.api.aws/v1/organizations/external_storage/$EXTERNAL_STORAGE_ID \
    -X DELETE \
    -H 'anthropic-version: 2026-10-21' \
    -H 'anthropic-beta: efs-2026-10-01' \
    --aws-sigv4 "aws:amz:$AWS_REGION:aws-external-anthropic" \
    --user "$AWS_ACCESS_KEY_ID:$AWS_SECRET_ACCESS_KEY" \
    -H "x-amz-security-token: $AWS_SESSION_TOKEN" \
    -H "anthropic-workspace-id: $ANTHROPIC_AWS_WORKSPACE_ID"
```

Mei fills in the region, access key, secret key, session token and workspace ID variables. For `EXTERNAL_STORAGE_ID`, storage whose `provider_config.type` is `aws` uses its bucket ARN, `arn:<partition>:s3:::<bucket_name>`, in place of an `estrg_` ID. If the storage is `draining`, a 400 can mean the delete started a removal that can't be undone.